**`Gateway login would go through proxy <proxy>, which is not on a private network`**

Claude Code refuses `/login` with this message when `HTTPS_PROXY` or `HTTP_PROXY` applies to the Claude apps gateway host and the proxy's hostname resolves to a public address. A proxy that resolves only to private addresses is allowed and doesn't raise it. To fix it, add the gateway host to `NO_PROXY` on the developer's machine so the connection is direct; the message gives the exact entry. Switching to a proxy with a privately resolving hostname also works.